**Is there a special endpoint for schema-enforced tool calls on Claude, and which models can I point at it?**

No special endpoint is involved. Strict tool use, which makes Claude's tool inputs follow your JSON Schema, works through the Messages API at `/v1/messages`, and it is available on every model. Add `"strict": True` to the tool definition, as in this Python SDK call to `claude-opus-5-6`:

```python
client = anthropic.Anthropic()
response = client.messages.create(
    model="claude-opus-5-6",
    max_tokens=1024,
    messages=[{"role": "user", "content": "Find a hotel in Paris"}],
    tools=[{
        "name": "search_hotels",
        "strict": True,
        "input_schema": {
            "type": "object",
            "properties": {"city": {"type": "string"}},
            "required": ["city"],
            "additionalProperties": False,
        },
    }],
)
```

Type-safe parameters are guaranteed when the stop reason is `tool_use`.